**Office hours: "Why can I see our webhook endpoints but not edit them?"**

*Engineer:* My personal key lists our organization webhook endpoints under `/v1/organizations/webhooks`. I can't change one, though.

*Lead:* That's the Admin API beta where we register URLs for Anthropic to send organization events to, on the Claude API with the `webhooks-2026-10-07` header. What's your organization role?

*Engineer:* `developer`.

*Lead:* Then you have read access: list and get. Creating, updating, deleting, and replacing a signing secret all take `admin`.

*Engineer:* I only want the endpoint to receive storage events as well as encryption key events.

*Lead:* An endpoint's subscriptions live in `enabled_events`, and you set that field on create or update. So your change is an update. If you ever need a type outside the user profile, encryption key, and customer-owned storage groups, look at `enabled_events` in the API reference for creating an endpoint.

*Engineer:* Would a service account key avoid the limit?

*Lead:* It's accepted if it's scoped to the organization, but the role of its account still governs what it can do.

*Engineer:* And an access token with the `org:admin` scope?

*Lead:* The scope name doesn't override the role. Check the workspace too. A token scoped to any workspace besides our default one can't make a single endpoint management request, not even a list.

*Engineer:* What works for everything?

*Lead:* An Admin API key can make every one of those requests. The Claude Console is another route, but it manages endpoints only for some event types.